A TypeScript developer who has a plain JSON schema and wants Claude's structured output already parsed can call `client.messages.parse()` and read `response.parsed_output`. No Zod installation is needed. The schema is supplied as the `format` value of `output_config`, wrapped in the TypeScript SDK helper `jsonSchemaOutputFormat()`.

```typescript
import { jsonSchemaOutputFormat } from "@anthropic-ai/sdk/helpers/json-schema";

const response = await client.messages.parse({
  model: "claude-opus-5-6",
  max_tokens: 1024,
  messages: [{ role: "user", content: "Extract the email: john@example.com" }],
  output_config: {
    format: jsonSchemaOutputFormat({
      type: "object",
      properties: { email: { type: "string" } },
      required: ["email"],
      additionalProperties: false
    } as const)
  }
});
```